Lowering `ReviewExpiryDays` (`review_expiry_days` in the Terraform file) affects more than future files. The value is the number of days after which Safety Case files and your team's responses expire in a customer-owned Amazon S3 bucket for Enterprise Frontier Safeguards (EFS), a beta feature. Any new number covers the files the bucket already holds. A smaller number can therefore expire older files and remove earlier versions of files.